Single-session loading runs a Claude Code plugin in one session, and it comes in three forms. The `--plugin-dir` flag loads from a directory or `.zip` archive on disk. The `--plugin-url` flag loads from a URL. An environment variable covers situations where you can't add a flag: `CLAUDE_CODE_PLUGIN_DIRS`, which lists absolute plugin paths and requires Claude Code v2.1.280 or later. Managed settings can turn off `--plugin-dir` and `CLAUDE_CODE_PLUGIN_DIRS`.